**Q: API won't let me delete a customer's user profile. Why?**

Two conditions can block that delete when you offboard an Enterprise Frontier Safeguards (EFS) customer on Claude Platform.

The first is linked workspaces. The API refuses to delete a user profile until every workspace linked to it has been archived, so a single unarchived one is enough to stop you.

The second is a waiting period. If a bucket was attached, the API keeps refusing the delete until 3 hours have passed. Archive the linked workspaces, wait those 3 hours, and then send the delete request again. Archiving is permanent, so download or delete the workspace's files and message batch results before you do it.